**What does Epic mean by "immersion," and what does it have to do with trusting AI?**

Immersion is a long-standing requirement for Epic's developers: they go on-site, in person, and spend time at the elbow of clinicians and staff. There they learn workflows step by step, including where the software fits and where human interactions take place. Seth Hain, Epic's SVP of R&D, raised it when Anthropic's Jonathan Dahlberg asked how to build trust in AI in a clinical setting. Hain said trust has multiple layers, and the first is that clinicians and health systems need to trust that you truly understand their needs.